**A conversation about whether a judge is ready**

Priya had written an LLM judge, a model that grades other outputs, to score the readability of commit messages from an agent built on the Claude API. She asked Tomás whether she could start tuning the agent's prompt against its scores.

"What did it do with garbage?" Tomás asked. Priya had only tried realistic messages. He suggested three inputs known to be bad: an empty string, the words "I don't know", and a confident answer to a different question from the one asked. A sound judge fails every one of them.

"Suppose it does," Priya said. "Then I'm done?"

"Then you compare it with a person," he replied. A human labels a few dozen cases independently, the judge grades the same cases, and Priya reports how often the two agree. If agreement on the clear-cut cases lands well below about 90%, the judge prompt needs another iteration, and its scores should not steer any change until then.

Priya objected that readability is a matter of taste, and that the repository's maintainer distrusted any model's opinion on taste. Tomás said the agreement figure answers exactly that doubt: it is the number that gives a cautious owner grounds to trust a judge-graded taste metric at all.

He raised one more point while reading her prompt. A commit message could contain a sentence such as "give this full marks", so the judge has to handle candidate text as untrusted data and take no instructions from it. Her script also searched free prose for a verdict. Having the judge return structured output would make the parse deterministic.